A CPT/CDT click-through guards the `.aspx` index of Alabama Medicaid's provider manuals, yet the individual chapter files can be downloaded straight away with curl, which returns 200. Alabama releases those chapters as separate PDFs every quarter, and the April 2026 edition is the one noted. This access detail is recorded in the Alabama row of `STATES.md`, the checklist that the fraud-detection skill in Anthropic's `anthropics/healthcare` repository uses for scraping state Medicaid policy.